**Q: How do I keep my vector index and BM25 index loaded with the same chunks without calling each one by hand?**

Let one class hold all the indexes and pass every document along. The Python `Retriever` class for hybrid search in Claude Academy's "Claude with Amazon Bedrock" course does it this way:

```python
class Retriever:
    def __init__(self, *indexes):
        self._indexes = list(indexes)

    def add_document(self, document):
        for index in self._indexes:
            index.add_document(document)
```

The `*indexes` parameter accepts any number of indexes and stores them in a list. A single call to the retriever's `add_document` then loops over that list, so every index receives the document. This works because `VectorIndex` (semantic search) and `BM25Index` (keyword search) both have an `add_document()` method.